Claude can execute code bundled in an Agent Skill while the contents of that code stay out of its context. The Skill's instruction file supplies the reference. In a PDF Skill, `pdf/forms.md` says to run `python ./extract_fields.py <input.pdf> <fields.json>` from that file's directory, so the relative path points to `pdf/extract_fields.py`. This arrangement is known as bundling executable scripts alongside instruction files.